Once a shopper reaches checkout, a furniture store's assistant gains a tool that renders the chosen sofa in a room photo, and it loses most other tools when the order is placed. A cleanup step withdrew everything at once, and delivering the finished render returned a 400 error.

Mid-conversation tool changes work with async tools on the Claude Messages API. A custom tool defined by a `tool_addition` block can have async calls, answered with `status: "running"` and completed by a late result. Withdrawing the render tool with a `tool_removal` block is fine too, since its call still accepts late results.

The error came from the wait tool. In a request with a running result or a late result, the wait tool must be available after the last message, so exclude it from the cleanup.